**Q: I learn best from examples. What's a concrete thing Claude can do once it's linked to my work apps?**

Claude links to work apps through Connectors, integrations powered by the Model Context Protocol (MCP). Anthropic's October 31, 2025 article on MCP showed several. The Canva Connector allows Claude to generate new designs directly within Canva, using MCP to connect to the tools Canva provides for generating designs on the canvas. The Notion and Linear Connectors can be used together: Claude accesses your pages in Notion and uses them to update tickets in Linear. In that case MCP carries unstructured context into organized tickets in a separate project management system.